A procurement app runs several cooperating agents, and one of them must get a manager's approval before submitting a purchase order. The run has hit its spending limit, yet its status says it is waiting on the manager. The developer wonders whether the approval will even be accepted.

It will. In a multiagent Claude Managed Agents session with a session budget (one spend cap shared by all threads), a pending tool ask outranks the cap. With one thread at `requires_action` and another at `budget_reached`, the session reports `requires_action` at the session level.

The app answers as usual, here with a `user.tool_confirmation` event. That is a settle event, one that resolves work already in progress, and settle events are not blocked at the cap. Answering does not resume the thread paused on budget, which needs a budget change or removal. A session-level `requires_action` can thus coexist with a reached cap.